Amazon Bedrock, the access path to Claude chosen by the cybersecurity startup Kai, paid off during Kai's model evaluation, according to the Kai case study on claude.com. Identity, access control, and logging patterns were already in place, so the team spent its time testing model quality against real workflows rather than on procurement and security setup. CTO Damiano Bolzoni added, "Using fewer vendors means leaner infrastructure and tighter control over how customer data is handled."